**Q: I wrote my thesis plan two years ago and feel guilty whenever I drift from it. Am I right that Anthropic's bio-research plugin would tell me it's fine to change course?**

Yes. The plugin's Decision Tree Navigation skill says that at any decision point you should rarely follow your plan from 2 years ago, because there will be a better alternative. It gives four reasons the landscape changes once a project is under way: you have learned from initial experiments, new papers have been published, technology has advanced, and your assumptions have been tested. The skill also holds that most trainees should spend more time on their project's decision tree, meaning the points where the work could branch onto another path.